"Don't let infrastructure slow down your agent build" is an Anthropic piece on why enterprise agent projects get delayed. It argues that the difficulty of building the agent is rarely the cause. More often, according to the piece, projects are blocked on three other things: data, access, and infrastructure. It is listed under Agents on the Claude Resources page at claude.com/resources.